`--output` sets where the setup component for MCP tunnels on Claude Platform (research preview) writes its results. Both `setup init` and `setup renew-cert` accept it, in one of two forms:

```text
dir:/path
k8s-secret:NAME
```

The default is `k8s-secret:mcp-tunnel`, auto-detected when the command runs in a Kubernetes pod. Outside a pod the flag is required. The Helm chart passes `k8s-secret:<release>`.